**Counting platforms: how widely each Claude model offers computer use**

Eight platforms carry the computer use tool, through which Claude controls a desktop by screenshot, mouse and keyboard. They are the Claude API, Claude Models on Google Cloud (Anthropic managed), Claude Models on Google Cloud (Google managed), Microsoft Foundry (hosted on Anthropic), Microsoft Foundry (hosted on Azure), Amazon Bedrock, Amazon Bedrock (bedrock-runtime) and Claude Platform on AWS. Scoring the non-beta Opus, Sonnet, Haiku and Fable models out of eight makes their coverage easy to remember.

*Eight of eight.* Claude Opus 5.5, Claude Opus 5, Claude Opus 4.8, Claude Sonnet 5.5, Claude Sonnet 5 and Claude Haiku 5.5 have no gaps. Computer use on any of these six is available wherever the tool is offered.

*Seven of eight.* Three models miss one platform, and the missing one differs. Claude Sonnet 5.6 is not listed on Amazon Bedrock, although bedrock-runtime and Azure-hosted Foundry both have it. Claude Fable 5.1 and Claude Fable 5 show the opposite pattern: Amazon Bedrock lists them, and Microsoft Foundry (hosted on Azure) does not.

*Six of eight.* Claude Fable 5.2 and Claude Opus 5.6 combine both gaps. Neither appears for computer use on Amazon Bedrock or on Microsoft Foundry (hosted on Azure), and both are available on the remaining six platforms.

Within these families, every gap falls on one of two platforms, Amazon Bedrock or Azure-hosted Foundry. A higher version number also does not imply wider coverage. Opus 5.5 reaches two more platforms than Opus 5.6, Sonnet 5.5 one more than Sonnet 5.6, and Fable 5.1 one more than Fable 5.2.